A finance manager is sizing up a publicly listed technology company. He wants to see how much it invests in research, how much cash it generates, and how its price compares with similar firms. The formatting notes in the Corp Dev (Corporate Development) template of the S&P Global plugin's tear-sheet skill cover all three.

The Financial Summary should show R&D and FCF conversion prominently. FCF conversion is free cash flow divided by EBITDA. The template reads R&D intensity as a signal of how much value sits in IP versus services, and FCF conversion as a signal of integration complexity. Valuation Context with peer comps, a table of comparable companies' multiples, is required for public companies. When space runs short it must not be cut before the Ownership Snapshot, which goes first.